Four events require setup to run again on an Argo CD install of the MCP tunnel stack in Claude Enterprise that uses your own certificate authority (CA). You might replace the CA, start on a new cluster, lose the Secret the setup component made, or correct a wrong tunnel domain or ID. For a CA replacement or a correction, use the sync that makes that change. Each event needs a single full sync with `setup.skip` at `false`, after which the value returns to `true`.

```yaml
setup:
  skip: false
```